A legal operations specialist is deciding whether to let the team use an automated check of supplier paperwork, and he wants to know what happens between the request and the result. The vendor-check skill in Anthropic's Legal Productivity Plugin (repository anthropics/knowledge-work-plugins) lays out a six-step workflow for Claude. Step 1 identifies the vendor. Step 2 searches the connected systems. Step 3 compiles the status of each agreement found. Step 4 is a gap analysis of what exists and what might be missing. Step 5 generates a consolidated report. Step 6 handles missing sources, meaning key systems that are not connected via MCP. That last step has Claude state which sources were and were not checked, so the specialist can tell how complete a report is.